**Q: Which skill in the IDMP Plugin for Claude do I use to see past values of an attribute or try out an expression?**

Use idmp-attribute, the IDMP attribute skill in the TDengine IDMP Plugin from the Claude plugin marketplace. Checking history and evaluating expressions are both among its stated purposes. The same skill reads attribute definitions and attribute values, reserves names, and is meant for safely writing test data. In total that is five jobs: reading definitions and values, checking history, evaluating expressions, reserving names, and writing test data safely.